**The HIPAA-ready Claude Enterprise offering**

Anthropic offers a HIPAA-ready version of Claude to organizations that choose to process protected health information (PHI) through Claude. The offering has three parts: a Business Associate Agreement (BAA), functionality, and safeguards designed to support the organization's HIPAA compliance requirements. It exists only on Enterprise plans, whether self-serve or sales-assisted. Team plans and the individual plans (Free, Pro, Max, and Ultra) can't enable HIPAA.

The intended customers are HIPAA-covered entities and their business associates:

- healthcare providers, such as hospitals, clinics, and physicians
- health plans and insurers
- healthcare data processors
- business associates that handle PHI on behalf of covered entities
- other HIPAA-regulated entities

An organization that is unsure whether it needs the offering can settle the matter with one question: will it process PHI through Claude? If so, it needs the HIPAA-ready offering with a BAA.

Many standard Enterprise features are included, but enabling HIPAA does not place all of them under the BAA. Each feature has one of three statuses: covered by the BAA, available but not covered, or disabled. Because PHI should pass only through covered features, administrators have to know the status of each feature and configure the workspace to match.

The authority on those statuses is the Implementation Guide for HIPAA Entities, published on the Anthropic Trust Center. It lists every feature's status along with detailed implementation requirements and technical specifications. Viewing it requires an access request, and requests from domains that match existing customer accounts are approved automatically. The guide can also be downloaded directly during the HIPAA setup flow.